An analyst at a sales-email assistant vendor needs to see what was said in one particular exchange with Claude. The vendor's dashboard tries to read the message and gets a 404 error.

This vendor offers Enterprise Frontier Safeguards (EFS) to its customers on Claude Platform. When reading a message returns a 404 error, the next move depends on who holds the bucket.

If the vendor holds the bucket, the analyst looks there for the message's Transcript. If the customer holds the bucket, the customer is the one who reviews it.

In practice, the developer who maintains the dashboard can turn the 404 error into a useful hint. For a vendor-held bucket, the hint points the analyst to the Transcript in that bucket. For a customer-held bucket, it says that the review is the customer's to do.